**Q: Rust dev. Is there a separate crate for Claude Models on Google Cloud (Anthropic managed)? I went looking for something like the extra packages other languages have.**

You don't install a separate Google Cloud crate. Rust support comes from the `google-cloud` feature of the `anthropic` crate, and the setup also adds `tokio` with its `macros` and `rt-multi-thread` features:

```bash
cargo add anthropic --features google-cloud
cargo add tokio --features macros,rt-multi-thread
```

The client to use is `google_cloud::Client`. The feature name has a hyphen, while the module path has an underscore. This Rust client for Claude Models on Google Cloud (Anthropic managed) is in beta. It resolves your Google credentials and builds the base URL from your project, location, and workspace ID.